**TypeScript Agent SDK: what's the import for testing a custom `SessionStore`?**

Import `runSessionStoreConformance` from `@anthropic-ai/claude-agent-sdk/testing`. It runs the Claude Agent SDK's conformance suite, which checks that your adapter for mirroring session transcripts to external storage meets the SDK's behavioral contract. It requires Agent SDK v0.3.345 or later.

Call it in a test file with two arguments. The first is a function that returns an empty store. The second is an object carrying the `test` function, which comes from your test runner.

```typescript
import { runSessionStoreConformance } from "@anthropic-ai/claude-agent-sdk/testing";

// MyStore is your adapter; import `test` from your test runner.
runSessionStoreConformance(() => new MyStore(), { test });
```